The `match` object of an Anthropic federation rule states which Okta tokens the rule accepts in Claude API Workload Identity Federation. It can identify a service app by the `sub` claim, which Okta sets to the app's Client ID for `client_credentials` tokens. That ID goes in `subject_prefix`:

```json
"match": {
  "subject_prefix": "0oa1b2c3d4e5f6g7h8i9",
  "audience": "https://api.anthropic.com"
}
```

Custom claims added in the Okta authorization server's **Claims** tab can be matched instead, through the `claims` map or a Common Expression Language (CEL) `condition`.